**`Authorization: null` for a TypeScript client with no credential**

`Authorization: null` in `defaultHeaders` tells the Anthropic TypeScript SDK that the client has no credential of its own because a proxy adds one. In v1 of `@anthropic-ai/sdk`, which uses Claude API version `2026-10-21`, it is the only accepted way to say this. SDK v0 allowed either `Authorization: null` or `"X-Api-Key": null`.

```typescript
const client = new Anthropic({
  defaultHeaders: { Authorization: null }
});
```